**Q: Am I right that the review-reputation skill in Anthropic's Small Business plugin will sometimes recommend phoning a lapsed customer instead of emailing a coupon?**

Yes. When the goal is winning back a customer, the skill tells Claude to say plainly when a call from the owner beats a coupon. Its gotchas file gives the case of a big spender: "an email to someone who spent USD 9,000 reads as a mailing list." A call is one of three options Claude asks the owner about before it drafts anything, alongside an offer and a plain note.